**Comparison: Mem's note tools and collection tools**

The Claude Marketplace lists Mem as "The AI notebook for everything on your mind," and the listing says that connecting a Mem knowledge base gives Claude the full context of the user's "second brain." The integration exposes fifteen tools in total, eight that act on notes and seven that act on collections, which notes can be added to or removed from.

| Operation | Notes | Collections |
|---|---|---|
| List | list_notes | list_collections |
| Create | create_note | create_collection |
| Search | search_notes | search_collections |
| Get | get_note | get_collection |
| Delete | delete_note | delete_collection |
| Update | update_note | none listed |
| Trash | trash_note | none listed |
| Restore | restore_note | none listed |
| Add a note | not applicable | add_note_to_collection |
| Remove a note | not applicable | remove_note_from_collection |

Five operations appear in both groups: listing, creating, searching, getting, and deleting. Notes have three tools with no collection counterpart in the listing, namely update_note, trash_note, and restore_note. Collections have two tools of their own, add_note_to_collection and remove_note_from_collection, whose names describe moving a note into or out of a collection. That accounts for the difference in count, with five shared operations plus three for notes making eight, and five plus two for collections making seven.